**`serve(stdio())` in a Rust MCP server**

`serve(stdio())` runs a Rust Model Context Protocol (MCP) server built on the `rmcp` crate over the stdio transport. In the weather server tutorial (revision 2026-07-28) it is called on `Weather::new()` inside an async `main` marked `#[tokio::main]`, and it yields a service on which `main` then awaits `waiting()`. A stdio server must never write to stdout, because doing so corrupts the JSON-RPC messages and breaks the server.

```rust
#[tokio::main]
async fn main() -> Result<()> {
    let service = Weather::new().serve(stdio()).await?;
    service.waiting().await?;
    Ok(())
}
```